The roadmap for a vulnerability-reporting assistant lists two items side by side: turn on Anthropic's enterprise safeguards, and join Anthropic's program for cybersecurity work. The assistant uses Claude through Amazon Bedrock, and the developer has merged both into one task, assuming that finishing the first settles the second.

They are better tracked separately. Enterprise Frontier Safeguards (EFS) on Bedrock is a beta that the team accesses and sets up through AWS, using the guide at https://docs.aws.amazon.com/bedrock/latest/userguide/anthropic-efs-enterprise-data-controls.html. To use the Cyber Verification Program, the team also has to check what that program needs on Amazon Bedrock specifically.

Splitting the task gives the second item a clear first action: look up the Cyber Verification Program's needs for Bedrock, and schedule the work from what they turn out to be.